**The smallest way to give an agent a new capability**

Teaching an agent to roll dice with a random number generator takes one file of fewer than 20 lines. The file is named `SKILL.md`, and the folder that holds it is what the Agent Skills format calls a skill. No second file is needed for the result to work: the dice-rolling skill, named `roll-dice`, runs from its `SKILL.md` alone. Anyone asking what a skill must contain can start from that shape, a folder with a `SKILL.md` file inside it.